"One thing that can cause trouble here is that the train split was picked from the lowest-scoring cases. Those cases can improve on re-run by chance alone. You might consider re-drawing the split at random." This remark about a Claude API eval reports what was seen, gives the reason it could matter and names a single change, while the person who owns the eval still decides. That is the observation-and-suggestion form of an eval audit finding, preferred over declaring that something is wrong.